A backend engineer preparing a submission to the anthropics/claude-code-playground repository on GitHub knows that an automated check looks for leaked keys. She is tempted to skip her own review and let the automation catch anything she missed.

The repository's pre-flight checklist, `_template/PREFLIGHT.md`, tells her not to rely on that alone. It forbids secrets, tokens, API keys, credentials and internal email addresses in an entry. It acknowledges the automation and still asks for a manual pass: "CI runs a secret scan, but check anyway, including screenshots and transcripts." CI here is the repository's continuous integration.

She goes through the entry herself before opening the pull request. The code is clean, but a terminal screenshot shows an API key and the session transcript contains an internal email address. She removes both.